Remove-only requests, which replace a Claude Tag Bundle's repository or plugin list without adding anything, pass under three organization restrictions in the Claude Tag API (beta, Claude Enterprise organizations only). The first is approval for a customer-managed encryption key (CMEK), or a setup where Anthropic cannot rule out such a key. The second is data storage outside the US, and the third is not being enabled to run Claude's sessions in the cloud. A restricted compliance configuration or actual CMEK use takes precedence if either also applies. Adding a removed entry back might be impossible.